While reviewing a colleague's hook script, Dmitri notices that it reads a variable called `CLAUDE_RUNNER_POOL_ID`, yet the command that starts the runner passes `--environment-secret-file`. He suspects that one of the names is out of date and is about to rename the variable so that everything matches.

He should leave both as they are. Claude Code self-hosted environments, which run cloud sessions on your own infrastructure through a runner process and are in public beta on Team and Enterprise plans, use two words side by side. The CLI flag and environment variable names say `environment`, as in `--environment-secret-file`. A few of the environment variables passed to lifecycle hooks still say `pool`, and `CLAUDE_RUNNER_POOL_ID` is one of them. When Dmitri starts the runner he writes the `environment` form, and when a hook needs that variable it reads `CLAUDE_RUNNER_POOL_ID` exactly as spelled.